**We're on Heroku, not Google Cloud. I assumed the Migration to AWS plugin was GCP-only, so it's no use to us, right?**

That assumption is mistaken. The listing for Migration to AWS in the Claude plugin marketplace on claude.com names two starting points for a move to Amazon Web Services: Google Cloud Platform (GCP) and Heroku. Its wording is "Supports GCP and Heroku migrations." The confusion is understandable, because the listing's detailed description of the five-phase workflow and its example prompts concern GCP. Heroku is nonetheless named alongside GCP as a supported provider to migrate from.